Interactive security training is available inside Claude to users of a Defense.com portal. The steps of a session can be read from four tool names: starting one is `start_training_session`, answering is `submit_training_answer`, requesting a hint is `get_training_hint`, and checking status is `get_training_session_status`. The plugin that bundles these tools, alongside its threat queries, is Defense.com Threat Analysis in the Claude marketplace.